Priya coordinates sales for a small printing shop. When she asks for a meeting to be recorded, she never says which sales opportunity it belongs to, and she is curious how the right one gets picked.

The log-call example in the crm-autopilot skill of Anthropic's small-business plugin resolves the deal from an attendee who is already a HubSpot contact. In the sample data, the lookup of `sarah.lin@acme.com` finds Sarah Lin, and her only open deal is Acme Q2 Expansion. With just one open deal on that contact, the match is unambiguous, and the call is logged on that deal. The other attendee, Ben Rivera, isn't in HubSpot at that point, so the match comes from Sarah's record.

The condition matters for Priya: the example's match is unambiguous because the existing contact has a single open deal.